Threshold compaction and on-demand compaction are the two ways the Claude SDK tool runner, a beta helper for the agentic loop, shortens a long conversation. With the first, the API summarizes the conversation once it reaches a token threshold that you can set. With the second, your code chooses when to compact. Pick one per runner: as long as `context_management` holds a `compact_20260112` entry, which enables the threshold kind, the runner can't compact on demand.